Reading the commit history of a hotel booking engine's auto-fix service, a new hire sees that a 2025 commit renamed the file-editing tool and deleted one command handler. The message says only "Claude 4", and he wonders whether features were lost by accident.

The commit mirrors a release of the text editor tool. Version `text_editor_20250429`, dated April 29, 2025, was the release for Claude 4. It updated the tool's name to reflect its architecture built on `str_replace`, the command that swaps an exactly matching piece of text. It removed `undo_edit` and kept every other capability, so `view`, `create`, `str_replace` and `insert` remained.

The later `text_editor_20250728` (July 28, 2025) fixed some issues, added the optional `max_characters` parameter, and was otherwise identical. A Messages API request declares it with the name `str_replace_based_edit_tool`.